A developer building a recipe-planning app keeps a folder of copied API notes and pastes them into every coding session with Claude, hoping the generated integration code will be current. The notes go stale, and someone has to maintain them.

The `claude-api` skill replaces that folder. It is an open-source Agent Skill that supplies Claude with up-to-date API reference material, SDK documentation and best practices. Its material spans two Anthropic surfaces: the Messages API, and Claude Managed Agents, which is in beta. The recipe app's chat feature falls under the first, and a server-managed agent added later would fall under the second.

The skill is bundled with Claude Code. It activates when the developer asks for help building something with the Claude API, and it can also be called by hand:

```text
/claude-api
```